Halfway through fixing a mobile app bug, Tunde realizes that Claude also needs the private design-tokens repository. He adds it to the running session, and git reports an authentication error.

Tunde's session runs in a Claude Code self-hosted environment (public beta, Team and Enterprise plans), where cloud sessions execute on runners inside his company's network. A repository added mid-session is cloned by Claude itself, using `git clone` over HTTPS. On a runner started without `--use-anthropic-git-proxy`, that clone fails with a git authentication error if nothing on the host can read the repository.

To avoid the failure, Tunde selects every repository the work needs at the moment he creates the session. The runner, or the operator's `checkout` lifecycle hook, then performs those clones instead of Claude. If a mid-session clone does fail, the remedy is to give sessions git access to that repository.